**MongoDB plugin for Claude: what it is**

The MongoDB plugin appears in the Claude plugin marketplace on claude.com under the name "MongoDB". Its listing calls it the "Official Claude plugin for MongoDB (MCP Server + Skills)." The parenthetical names the two parts that the package brings together: an MCP Server and Skills. Both are delivered in this single plugin, whose marketplace page is https://claude.com/marketplace/plugins/mongodb.